**Q: The preview of the Excel dashboard Claude made looks pretty plain, and I can't see any color scales. Did it ignore my formatting instructions?**

Don't judge by the preview alone. File previews in the Claude chat show the basic structure of generated Excel and PowerPoint files but miss many details. For an Excel dashboard, those details include working formulas, conditional formatting with color scales, frozen header rows for easy navigation and the selected typography. Download the files and open them to see their full quality. Working from the downloaded files also lets you continue editing with complete fidelity. If something still looks wrong in the real file, tell Claude specifically what to change.